Interface metrics is section 7 of the dossier template in binder-gauntlet, Anthropic's skill for de novo miniprotein binder design. It shows five measures for the designs and the positive control side by side: buried SASA (solvent-accessible surface area), shape complementarity, H-bonds/salt bridges, buried unsatisfied polar atoms, and interface hydrophobic fraction. The template treats these metrics as uncalibrated unless Rosetta or FoldX is available.